**Browsing the memory versions of a store from Python (beta)**

Memory versions are addressed under the memory store. A GET on /v1/memory_stores/{memory_store_id}/memory_versions produces `SyncPageCursor[BetaManagedAgentsMemoryVersion]`, and appending /{memory_version_id} narrows the result to one `BetaManagedAgentsMemoryVersion`. Enumeration starts from the store ID, whereas fetching a single version takes the version ID first and the store ID by name. The Anthropic Python SDK provides the two beta calls as `list(memory_store_id, **params)` and `retrieve(memory_version_id, *, memory_store_id, **params)` on `client.beta.memory_stores.memory_versions`, reached from the SDK client.

```python
mv = client.beta.memory_stores.memory_versions
page = mv.list(memory_store_id, **params)
one = mv.retrieve(memory_version_id, memory_store_id=memory_store_id, **params)
```